Whole-task time and time to first visible output are the defaults that `/claude-api latency-optimize` assigns to two kinds of Claude chat. Whole-task time, covering every model call and tool run, is the usual measure for a chat or agent whose user wants the finished result. Time to first visible output, the delay until the first text or tool call after any thinking, is the usual measure for a chat that streams. The workflow states these defaults as assumptions about which wait matters.